With several messages queued on a Claude Managed Agents session, a cancel request sent as one more message would be processed only after them. A cancel needs an event that skips to the front and puts the session into `idle`, and `user.interrupt` does that. Use it when a person says "stop" or "nevermind". Expect no effect if the session is paused at its budget, since the platform accepts the interrupt there, ignores it and keeps no record of it.